**No back-lookup needed to identify the tool behind a result**

A policy in a Claude Enterprise Inference hooks server that treats one tool's output differently from another's can decide from the result block itself, because the tool's name is repeated there. Arguments are a separate matter and sit on the call, in the `input` field of the `tool_use` block. Information about who runs or provides the tool is on that block as `tool_info`, solely in tool call frames and omitted (not `null`) elsewhere. The field shared by `tool_use` and `tool_result` is `tool_name`.